**On-call runbook: inspecting the Google identity token behind Claude API federation**

Use this runbook before the first Workload Identity Federation (WIF) exchange from a Google Cloud workload, and again whenever an exchange is refused. The exchange is the call that turns a Google identity token into a Claude API access token, and a federation rule in the Anthropic organization decides which tokens qualify.

**1. Decode the token from inside the workload.** This command asks the metadata server for an identity token and prints its payload:

```bash
curl -sS -H "Metadata-Flavor: Google" \
  "http://metadata.google.internal/computeMetadata/v1/instance/service-accounts/default/identity?audience=https://api.anthropic.com&format=full" \
 | jq -rR 'split(".")[1] | gsub("-";"+") | gsub("_";"/") | @base64d | fromjson'
```

**2. Compare three claims.**

- `iss` has to read `https://accounts.google.com`.
- `aud` has to read `https://api.anthropic.com`.
- `email` has to be the same address that the federation rule lists.

**3. Run the exchange** once those three agree.

**4. If it fails, get the reason from the Claude Console.** A refused exchange can come back as a `401` `authentication_error` with the message `Authentication failed`. That response is opaque and does not say what went wrong. The deny reason is recorded on the authentication history page, `platform.claude.com/keys/workload-identity?tab=history`.

**5. Look for a missing `email` claim first.** Among Google Cloud-side causes it is the most frequent one. The command in step 1 includes `format=full`, which is what makes the token carry `email`. Check that the workload's own metadata request has that parameter too, and add it if it does not.